**`!scheduled` in Claude Tag**

The `!scheduled` command lists the routines (standing jobs such as scheduled posts and channel watches) that Claude Tag has in a Slack channel:

```text
@Claude !scheduled
```

It returns the channel's routines wherever you send it, including from inside a thread. Plain language also works, as in "what routines do you have set up in this channel?", with one difference. Asked that way from within a thread, Claude lists the thread's own routines first and may leave out the rest of the channel's. Requesting "every routine in this channel" gets the complete set.